The Legal Productivity Plugin, Anthropic's plugin for in-house legal teams, lists four target personas. Commercial Counsel handle contract negotiation, vendor management and deal support. Product Counsel cover product reviews, terms of service, privacy policies and intellectual property (IP) matters. Privacy / Compliance deals with data protection regulations, reviews of data processing agreements (DPAs), data subject requests and regulatory monitoring. Litigation Support covers discovery holds, document review prep and case briefings.